Three replies sit on a purchasing director's desk. One vendor priced a whole lot, another folded the die cost into each piece, and the third gave a single turnaround figure. Her team spent a day lining them up, and she asks what would have prevented it.

Anthropic's Claude for Manufacturing plugin has an answer in its `supplier-quote-request` skill: tell suppliers the shape of the reply in the request itself. The skill calls the mandated bid structure, a required layout for prices, tooling, lead times and exclusions, "the highest-leverage line in the whole package." Its reasoning is that without it, three suppliers reply in three shapes and the buyer normalises all three by hand before comparing anything. At that point the comparison is partly the buyer's own reconstruction. Claude specifies the structure in Step 6, along with a response due date.